While reviewing a screenplay-editing tool, a developer finds that the code retries requests that Claude declined, but rebuilds each retry freely, sometimes altering the content. A colleague mentions that some of these retries might qualify for a credit.

The feature is fallback credit on Claude Platform. It is redeemed through a credit token, which a refusal has under certain conditions, and the retry has to meet matching requirements. The "Fallback credit redemption" page explains when a refusal has a credit token, what a retry must match, and how each mode and platform handles it. The developer should not assume that every refusal carries a token. She checks the conditions, compares her rebuilt retries against what must match, and reads the handling for the mode and platform her tool uses.